The Zoom plugin's Meeting SDK (Windows) skill compares three custom UI approaches for the Zoom Meeting SDK. SDK-rendered, where the SDK draws the video, has minimal rendering effort, low CPU usage because the SDK uses D3D, low code complexity, and takes hours to implement. Self-rendered, where the app draws raw frames, has high effort and high complexity, higher CPU usage unless GPU-accelerated, and takes days. Hybrid, which combines the two, is medium on effort, CPU and complexity, with a time estimate of hours plus targeted raw data work.